# Reference card: logging a Claude prompt cache pre-warm (Python SDK)

A pre-warm is a Messages API call that fills the prompt cache before users arrive. Setting `max_tokens` to 0 makes the API ingest the prompt, write at any `cache_control` breakpoint, and return straight away. The user turn is an unanswered placeholder that needs some non-whitespace text.

```python
client = anthropic.Anthropic()
prewarm = client.messages.create(
    model="claude-opus-5-6",
    max_tokens=0,
    system=[{
        "type": "text",
        "text": "You are an expert software engineer...",
        "cache_control": {"type": "ephemeral"},
    }],
    messages=[{"role": "user", "content": "warmup"}],
)
print(prewarm.stop_reason, prewarm.content)  # max_tokens []
print(prewarm.usage.model_dump_json())
```

| Field | Value in the example response | What to note |
|---|---|---|
| `type` | `"message"` | The usual response object |
| `content` | `[]` | Expected, not an error |
| `stop_reason` | `"max_tokens"` | Expected for this call |
| `stop_sequence` | `null` | |
| `usage.output_tokens` | 0 | No output is billed |
| `usage.cache_creation_input_tokens` | 5120 | Confirms a cache write |
| `usage.cache_read_input_tokens` | 0 | Nothing was read from cache |
| `usage.cache_creation` | 5120 five-minute, 0 one-hour | Writes split by TTL (cache lifetime) |
| `usage.iterations` | One entry of type `"message"` | Repeats the token counts |
| `usage.service_tier` | `"standard"` | |
| `usage.inference_geo` | `"global"` | |

The token counts come from one sample with a full-length system prompt, so yours will differ.

Budget for these calls. A pre-warm whose prefix is not yet cached incurs the same cache write charge that any other request would, which makes `cache_creation_input_tokens` the number most worth logging. The entry's TTL still applies afterward: keeping the default cache warm takes a new pre-warm at least every 5 minutes.